A standalone organization, meaning one with no parent organization, will not find `trusted_device_enrolled` or `account_deleted` in its Compliance API Activity Feed results. Those events are attached to a member's account, and such organizations do not receive them. Within a parent organization's structure, a key tied to a single linked organization does not return them either, and it returns copies of sign-ins and sign-outs in their place. The credential that does return account-level activities is the key for the parent organization.